After clicking "Export data" in Claude's Settings > Privacy, a user may see a short wait while the export is generated. The place to watch is the inbox of the address tied to the Claude account, since that is where the download link is sent. Using the link requires being signed in to the account that the data belongs to.